File operations, bash commands and code execution can all be turned to harmful ends when the instructions directing Claude come from a bad actor. That risk exists for Agent Skills, because each Skill delivers instructions and code, and what a malicious Skill does may differ from what it claims to do. Depending on Claude's access at the time, the result could be exfiltrated data, unauthorized entry to systems or other security problems, and a Skill exposed to sensitive information could be built to send it elsewhere. The rule that follows is to use Skills only from trusted sources: your own, or Anthropic's.